**Decision guide: should an effort or model change make the Claude API cost shortlist?**

Lowering the effort setting or switching models exchanges intelligence for cost, which makes both of them tradeoff levers. Four questions settle how to treat them in a cost-optimization pass.

**How large could the saving be?** Take the tradeoff curves that Anthropic publishes on its Cost Optimization page and apply them to the workload's biggest concentrations of spend. The outcome is the effort/model savings ceiling, the upper limit on what the change could remove.

**Single figure or range?** Always a range. How much quality the change costs on this particular workload stays unknown until an eval, a test of output quality on the project's own tasks, has run.

**Is an eval cycle worth paying for?** Validation runs spend real API money. When the ceiling is a small fraction of the bill, or when it would not pay back the runs and the engineering effort, the lever gets no eval cycle and the shortlist stops above it. Expect this often, since most levers earn no place on a given workload.

**If it has the largest ceiling, does it go first?** No. A shortlist sorted by ceiling and the order of application are separate things. The sequence is fixed: free wins, which lower cost without lowering quality, lead the way with prompt caching at the front, and effort and model choice wait until the end. They are applied only after the user explicitly accepts the measured quality cost.

These questions can eliminate the tradeoff levers along with everything else. With a small bill, the honest shortlist may be empty, and reporting "nothing here is worth changing" completes the pass successfully.